A QA lead is uneasy about handing long jobs to an AI that works out of sight. If it runs for a long stretch unattended, how will he see what it actually did and checked?

Cursor co-founder Michael Truell addressed this in a Q&A with Anthropic. He said Cursor, the AI coding platform, had been doing recent product work on remote coding agents that can run for long periods of time. About reviewing the results, he said: "The agents can come back to you and show their work with a video of what they've run and tested." Truell credited the computer use capabilities coming out of new Claude model releases with enabling that work. He also described giving coding agents their own computer as one of the important blockers to tackle.